A sales representative leaves his laptop on a train while still logged in to Claude. His IT lead wants that login ended, but the representative remains an employee and must keep his place on the team.

Sign Out User, an endpoint in the Claude API beta reference, fits this case:

```
POST /v1/organizations/users/{user_id}/sign_out
```

It signs a member out of Claude everywhere without removing them from the organization. It ends their sign-in sessions and removes their trusted devices wherever they use Claude. That reach goes beyond the company's own organization: it includes other organizations and individual plans, so the IT lead should warn the representative that any personal Claude plan is affected too. Remove User (`DELETE /v1/organizations/users/{user_id}`) would be the wrong call here, because it takes the member out of the organization.